Both Anthropic skills and custom skills from an organization's library can be attached to an agent while it is being configured visually, before any code is written. For Claude Managed Agents, a beta feature on the Claude API and Claude Platform on AWS, this attachment is made in the Claude Console agent builder. The part of the agent definition to look for is named Skills.